The server checks for the Claude Desktop older-servers change (the notice "Claude may stop connecting to some older servers") test whether HTTPS and SSH servers support newer encryption methods. Administrators of Claude for Government and Claude Desktop on third-party (3P) run them from their users' network. Two groups of servers need checking: those that the plugins' command-line tools connect to, and those on the list of allowed hosts. For a wildcard entry on that list, such as `*` or `*.example.com`, check the servers that users have Claude connect to.